**Q: Claude Code keeps saying "Opus is experiencing high load." Did I hit my plan limit?**

That message is not one of the usage limit errors. Claude Code's error reference classes `Opus is experiencing high load` as a server error, and it treats `Fable is experiencing high load` the same way. These messages sit in that category too:

- `API Error: 500 Internal server error`
- `API Error: Repeated 529 Overloaded errors`
- `API Error: No response from API`
- `Agent terminated early due to an API error`

For recovery steps, open the server errors part of code.claude.com/docs/en/errors. A limit message is worded differently, for example `You've hit your Opus limit`, and is filed under usage limits.